**How should our reporting app identify itself when it calls the Claude Code Analytics API?**

Set the `User-Agent` header. That is the recommendation for anyone building an integration on the Claude Code Analytics API, because the header helps Anthropic understand usage patterns. The suggested form is an app name, a version and a URL: `User-Agent: YourApp/1.0.0 (https://example.com)`. In cURL it goes next to the version and key headers:

```bash
curl "https://api.anthropic.com/v1/organizations/usage_report/claude_code?starting_at=2025-09-08" \
  -H "anthropic-version: 2026-10-21" \
  -H "x-api-key: $ANTHROPIC_ADMIN_KEY" \
  -H "User-Agent: YourApp/1.0.0 (https://example.com)"
```

Swap in your own app's name, version and address. Authentication still comes from Admin API credentials, here the Admin API key in `x-api-key`.